Hana writes firmware for a networked printer and wants a full map of everything a stranger can touch before logging in, whatever the settings, including the login code she could never remove. She should know which part of the attack-surface-analysis pipeline in the Claude Security plugin for Claude Code produces it. Stage 1, Default Attack Surface Reduction, does not. It gates what the default configuration reaches, meaning it drafts patches that restrict reachable code that default functionality leaves unused. The map Hana describes is the reachability inventory, and it is stage 2's job. That inventory is independent of configuration and covers code reachable pre-authentication, 0-click (with no victim action), or before a required protocol state transition. It includes code that is used, intended and cannot be gated, so login code like hers falls within its scope.